With nothing configured, the Computer Toolset Quickstart in anthropics/claude-quickstarts runs `claude-sonnet-5-5` and connects to a VNC server at `127.0.0.1` on port `5900`. Each of those defaults can be changed through an environment variable. A different model is chosen by setting `MODEL`. A server on another port is reached by setting `VNC_PORT`, and a server on another host by setting `VNC_HOST`.